An engineer preparing a daily status report for the team has to collect recent activity that is spread across several tools. Anthropic publishes a skill that gathers this activity into one standup update. It is invoked as `/standup` and ships with the Engineering plugin. The definition lives on GitHub in the `anthropics/knowledge-work-plugins` repository, at the path `engineering/skills/standup/SKILL.md`.